**Needs update** is a label that can appear next to a site in **Settings > Capabilities > Credentials**, where Claude Science (beta) API keys are saved. When you see it and Claude isn't using your key, save the key again. The type of chat matters too: if Claude didn't use the saved key, start a new chat that is not shared, not connected to your own compute, and not inside the new version of projects (beta).